**Q: I've parsed plenty of audit feeds, so I read `current_value: null` on a `computer_access_enabled` entry in Claude's Compliance API as "turned off". Correct?**

No. For this entry, a null `current_value` tells you that the saved value was cleared and the organization's default is back in force. A null `previous_value` is the mirror case: nothing had been saved, so the default was what applied.

The entry sits in the `updates` array of a `ClaudeOrganizationSettingsUpdated` activity returned by `GET /v1/compliance/activities`, and it tracks the "Computer access" setting. That setting decides whether members can let Claude reach the files, apps and browser on their own computer from scheduled tasks, Claude on the web, or Claude for iOS and Android. It covers only members whose role allows this.